**Honoring a user's language setting**

If a user sets Korean in their preferences and then types a question in English, the message alone does not reveal that choice. Claude infers its reply language from the conversation unless told otherwise, so the application has to pass the selection along. The recommended method on Claude Platform is to take the value that the user picked and interpolate it into the system prompt.